**Removing a value that claude.ai won't let people remove**

A script using an Admin API key with the project tag scopes can strip a tag value that users of claude.ai may only replace. Nothing returned by the Claude Admin API identifies the keys in this category, so code can't look them up there before removing values. The keys concerned are required tag keys, meaning those the organization requires on newly created projects. This applies to the project tags beta.